**Q: Once dynamic workflows are enabled on my Claude Managed Agents agent, I assume the `multiagent` field is also where I say when a run should begin?**

No, that guidance belongs in the system prompt. For dynamic workflows, a beta feature of Claude Managed Agents announced on October 9, 2026, the `multiagent` field is what turns the feature on:

```json
{"type": "multiagent_20261001", "workflows": {"type": "enabled"}}
```

With that set, the developer uses the agent's system prompt to tell it when to start a workflow run. A workflow run is the server's background execution of a program the agent writes, which sends many agents out in phases and merges what they return.